On her second day, a junior data engineer named Mei opens `/plugin` in Claude Code and finds a line on the **Errors** tab ending in `isn't installed here`. The repository's `.claude/settings.json` lists the plugin under `enabledPlugins`, so she assumed it would arrive with the clone.

Listing a plugin in a repository's `enabledPlugins` doesn't install it. After the marketplace, meaning the catalog the plugin comes from, is registered, every contributor installs the plugin with this command:

```bash
claude plugin install <name>@<marketplace> --scope project
```

The error line can keep showing until Mei runs it. One case skips this step: if the marketplace is a local `directory` or `file` marketplace and it lists the plugin with a relative-path `source`, contributors need no install.